An instruction given as a reply steers only the task running in that Slack thread. A team that wants Claude to follow the same rule in later threads too needs somewhere longer-lived to put it. Claude Tag, Anthropic's hosted Slack app, provides a store of instructions scoped to one channel that Claude reads at every session there, called channel memory.